**A calendar assistant can't save a renewable login**

A scheduling assistant connects to a calendar service. Its developer wrote sandbox code that stores the OAuth login along with renewal details and then tests it, and both requests are refused.

In Claude Managed Agents (beta, header `managed-agents-2026-04-01`), that login is an `mcp_oauth` vault credential, and both calls already fail from a `limited` cloud sandbox, ahead of the staged errors that begin December 14, 2026.

| Call | Session's organization key | Another organization's key |
| --- | --- | --- |
| Create or update an `mcp_oauth` credential with a `refresh` block | 403 | 403 |
| Validate an `mcp_oauth` credential | 400 | 400 or 403 |

The block is named `Refresh` in the C# and Go SDKs. No choice of key gets around either error, so the developer moves the saving and validating calls out of the sandbox.